**`... still unresolved: <names>`**

In Claude Code, this plugin message lists dependencies that aren't met, with their names in place of `<names>`. To find out why each one fails, run the following in your shell:

```shell
claude plugin list
```

The output shows the individual dependency errors, such as `Dependency "<dep>" is not installed` or `Dependency "<dep>" is disabled`. Fix each one according to what its message says.